**Self-test: EFS storage and settings on Google Cloud**

These questions cover Enterprise Frontier Safeguards (EFS, in beta), under which a platform keeps retained Claude prompts and responses in its own Cloud Storage buckets.

**1. A platform has two EFS buckets. How many notifications does it create?**
Four, two per bucket. After enabling `pubsub.googleapis.com` in the bucket's project, it runs the command below for `review-cases/` and again for `review-notices/`, so that neither a Safety Case nor a Safety Notice goes unseen.

```bash
gcloud storage buckets notifications create gs://YOUR_BUCKET \
  --topic=efs-cases --event-types=OBJECT_FINALIZE \
  --object-prefix=review-cases/ --project=BUCKET_PROJECT_ID
```

**2. The notifications exist. What else is needed before anyone is alerted?**
A Pub/Sub subscription for the ticketing or on-call tool.

**3. Which credential saves buckets and keys?**
A short-lived admin access token from the `ant` CLI. A Console Admin API key can't do it. After a 401 error, the token is exported again.

**4. Claude is called from one project and the bucket sits in another. Whose number is passed first to `client.beta.organization.providers.google.projects.data_controls.update` in the Python SDK?**
The calling project's. The bucket's `project_number` goes beside its `bucket_name` under the region in `storage={"type": "enabled", "buckets": {...}}`, with both values read from Terraform's output.

**5. What is `cmek` set to when the platform never created an encryption key?**
Nothing. The argument is left out.

**6. Must Google's data retention and data sharing settings be changed on a newly created project?**
No, both start off. An organization that uses the Cyber Verification Program consults its Anthropic account team before changing either setting.